The two-CA limit of a Claude Enterprise MCP tunnel is reached with just two installs when both have a setup token. An install is a copy of the tunnel stack on one cluster or host, and each install with a setup token adds a certificate authority (CA). The first such install fills one slot and the second fills the other. The tunnel is then at its maximum, with no free slot for the new CA that a CA replacement brings.